**A parser that expects empty fields**

Kenji wrote a script that processes Claude's Microsoft Office telemetry. It worked for colleagues who sign in with Claude accounts, then crashed on data from a subsidiary using Amazon Bedrock. The script looks up the email field and expects an empty value when there is none.

In the Office agents span schema for a custom OpenTelemetry collector, attributes marked [claude.ai-only] are populated only when the user signs in with a Claude account. They are absent on Amazon Bedrock, Google Vertex AI and gateway deployments. An absent attribute is omitted from the span entirely, so no key with a null value is sent.

Kenji's script should therefore test whether `user.email` exists before reading it. The same care applies to the `file.upload` span and all `mcp.*` attributes. These are claude.ai-only because file upload and MCP server connections are Claude platform features.